Before rewriting a Slack channel's Claude Tag guidance, an admin may want only the text saved on that channel. A read of the channel's stored values supplies it, the same kind of read supplies a workspace's text, and claude.ai shows the text of the Slack defaults. What won't isolate it is the instruction source list in the Claude Tag API (beta, Claude Enterprise only). That list orders the contributing levels from broadest to nearest without showing where each one's text stops, is empty if none contributes, and names only the channel or workspace itself in a stored-values read.